`SKILL.md` frontmatter is YAML metadata that every Agent Skill for Claude must supply, and it has two required fields with validation rules. The `name` field takes at most 64 characters. The `description` field takes at most 1,024 characters and may not be empty. Neither field may contain XML tags. In addition, `name` is limited to lowercase letters, numbers and hyphens and cannot use reserved words.

```yaml
---
name: pdf-form-filling
description: Fills in PDF form fields. Use when a PDF form needs to be completed.
---
```